# Code review: Managed Agents session setup in Python

The pull request below adds a ticket-routing service and a throwaway experiment script, both using Managed Agents through the Anthropic Python SDK (`client.beta`).

**Comment 1: the production session is not pinned.**

```python
session = client.beta.sessions.create(
    agent=AGENT_ID,
    environment_id=ENV_ID,
)
```

A plain agent ID resolves to the latest version of the agent. Each `agents.update` call produces a new version, any key in the workspace can make that call, and it has no built-in approval workflow. As written, someone trying out a prompt would change production on its next session. Please pass an explicit version so that new versions remain invisible to this service until we promote one:

```python
session = client.beta.sessions.create(
    agent={"type": "agent", "id": AGENT_ID, "version": PINNED_VERSION},
    environment_id=ENV_ID,
)
```

**Comment 2: where `PINNED_VERSION` lives.**

Read this number from config, and put that config value through our normal review. Once production is pinned, people can create versions freely, because creating one is exploration and it receives no traffic. Changing the production pin is the act that alters which prompt customers meet, so it is the change a reviewer approves.

**Comment 3: the experiment script leaves resources behind.**

The script creates its own test agent and its own environment, the container template the agent runs in, and then exits. Add cleanup at the end, archiving each of the two:

```python
client.beta.agents.archive(AGENT_ID)
client.beta.environments.archive(ENV_ID)
```

In that script both IDs must refer to the test resources it created, not to the agent that the routing service uses.